A developer adding a graphical interface to a Zoom Video SDK for Linux app has to decide which platforms it runs on, how video frames get drawn and how threading works. Support for Windows, Mac and Linux, rendering through QPainter + QImage and threading by signals/slots describe Qt. A Linux focus, SDL2 + Cairo rendering and the Glib main loop describe GTK. This two-framework comparison comes from the Linux Video SDK guide in the partner-built Zoom plugin, hosted in anthropics/knowledge-work-plugins.